A florist has five minutes before opening and no patience for a wall of charts. She wants her weekly growth page to keep only the parts of the sales analysis that explain what happened.

That trimming is built into the marketing-monday skill in Anthropic's Small Business plugin. Its first step runs `growth-pulse`, a skill that produces a five-view dashboard of channel trend, funnel conversion, campaign return, product performance, and sentiment. The full dashboard does not go into the merged brief. Claude is told to carry forward three things only: the single sentence that explains the period, the biggest drop-off in the funnel, and any product that is carrying the whole trend. If one arrangement accounts for all of her growth, that product reaches the page, while the complete five views stay out.